**cma-sandboxes: node and network prerequisites**

The `cma-sandboxes` Helm chart in anthropics/anthropic-cli expects the Kubernetes cluster to be prepared in these ways before installation:

- It has nodes that run gVisor.
- On any cluster other than EKS, it has the RuntimeClass that names those nodes.
- Its CNI (the cluster's network plugin) enforces NetworkPolicy.

The chart installs none of these items, so the operator sets them up first.